**Questions and answers on Spellbook, Claude, and the lawyer's job**

*What is Spellbook?*
Spellbook is a legal AI company profiled in an Anthropic customer case study. Its Claude-powered agents draft and review contracts inside Microsoft Word and compare their terms against the market.

*What do lawyers do with the time that the product frees up?*
The case study says the recovered time lets them concentrate on judgment, negotiation, and strategy, which it describes as why they got into law.

*How does Spellbook's CEO see the profession?*
Scott Stevenson, CEO and co-founder, said, "I think it's the best time ever to be a lawyer." He recalled that many of his lawyer friends were not that happy in their jobs before AI, when 10 hours of their day would go to copying and pasting documents. Those friends now tell him, in his paraphrase, "I actually love my job."

*What did Spellbook's engineers say about Anthropic?*
Senior Engineer Jordan Weir said that many times in the last three years Anthropic had been "substantially ahead of anything anyone else was doing." He singled out Opus 4.6 as "absolutely groundbreaking." Both remarks are Weir's own assessment.

*What role does Spellbook want Claude to take next?*
The team wants Claude to move beyond reviewing agreements and into actually running them. The case study states this as a forward-looking goal, building on review agents that already handled about 530,000 contracts per month.